After answering all the setup questions, a legal operations manager at a hospital supplier wants to know what gets saved and how it is laid out. In Anthropic's employment-legal plugin (claude-for-legal repository), the cold-start-interview skill turns the answers into a practice profile, the plugin's configuration for that company.

Claude follows the structure of the template at `${CLAUDE_PLUGIN_ROOT}/CLAUDE.md` and writes the completed profile to the plugin config, creating parent directories as needed:

```
~/.claude/plugins/config/claude-for-legal/employment-legal/CLAUDE.md
```

Its key sections are the jurisdictional footprint (the states and countries with employees), the hiring and termination review triggers (when legal sees an offer or a termination), the high-risk flags, and the jurisdiction-specific escalation table. The file is plain text that the manager can read and edit directly, and it survives plugin updates.